**Q: Does Clio profile my account or my company's behavior?**

Not when Anthropic uses it for research or for aggregate analysis of how its products are used. In those runs, Clio, Anthropic's system for privacy-preserving data analysis, focuses all of its insights on broad, aggregate patterns only. It never analyzes the behavior of any specific individual or any specific customer, so neither a single person nor a single company is the subject of the analysis. The exception to know about is the different version of Clio that Anthropic uses to improve its safety systems. Results from those safety-focused runs can be linked back to individual accounts, and strict access controls restrict them to a small number of authorized staff.